**Questions and answers on data access in the Clear Street Studio connector**

*Which credentials does the Clear Street Studio connector for Claude use?*
According to its listing in the Claude marketplace, users sign in with the Clear Street Studio login that they already hold.

*How much can Claude see?*
The listing says that Claude only sees the accounts and data allowed by the user's Studio permissions.

*Who enforces that limit?*
Clear Street does. In the listing's words, "Every request is checked against your entitlements by Clear Street's own services."

*Are there tools for margin?*
Five of the listed tools have margin in their names:

```
studio-public-api.get_regt_margin
studio-public-api.create_regt_margin_simulation
studio-public-api.get_portfolio_margin
studio-public-api.get_portfolio_margin_details
studio-public-api.get_market_maker_margin
```

*What is listed for positions and orders?*
The general tools are `get_position` and `get_order`. Like all of the connector's tools, their full names begin with `studio-public-api.`.

*Do digital assets and event contracts have their own tools?*
Yes. Digital assets have `get_digital_asset_order` and `get_digital_asset_trade`. Event contracts have `get_event_contract_order` and `get_event_contract_trade`, plus a third tool, `get_event_contract_cash_balance`.

*Which tools mention inventory, locates or elections?*
The listing names `get_inventory` and `get_locate_order`, along with `get_election` and `get_election_withdrawal`. Because the listing says that every request is checked, the entitlement check covers requests for this data as well.